`secret/tunnel-setup created` is what `kubectl` prints once a setup token has been stored on a Helm install of a Claude Enterprise MCP tunnel. The step belongs to correcting the tunnel ID when setup created the certificate authority (CA). These commands remove any earlier Secret and prompt for the token that an Owner supplied:

```bash
kubectl -n mcp-tunnel delete secret tunnel-setup --ignore-not-found
(
  printf 'Setup token: '; read -rs TOKEN; echo
  [ -n "$TOKEN" ] && printf %s "$TOKEN" |
    kubectl -n mcp-tunnel create secret generic tunnel-setup \
      --from-file=setup-token=/dev/stdin
)
```

An install with another install name uses that name in place of `mcp-tunnel`.